**Q: Hooks from a plugin we use in Claude Desktop quit firing in local Code sessions after the December 22 update. We manage Claude Code settings in the Admin Console. What happened?**

Check whether the console sets `allowManagedHooksOnly`. Claude Desktop v19.56994.1 (December 22, 2026) changed local Code sessions in third-party (3P) deployments to apply the hooks and restrictions saved in your Admin Console's Claude Code settings. The exception is a computer whose own Claude Code managed settings keep them out.

If the console sets `allowManagedHooksOnly`, hooks of plugins from Claude Desktop stop. To have them run again, add those hooks to the console.